A business that keeps its finances in Qonto and wants to manage them from Claude can find a plugin for that purpose in the Claude marketplace. The plugin brings the user's business account into Claude through a connection named Qonto MCP. It is listed under the name Qonto, at claude.com/marketplace/plugins/qonto, with an "Add to Claude" link.